**`mcp__session_info__conversation_search`**

Listing this name in `disabledBuiltinTools` turns off access between chats and tasks in Claude Desktop on third-party (3P) and keeps project chats. It takes the place of `mcp__session_info__list_sessions` and `mcp__session_info__read_transcript`.

```json
[
  "mcp__session_info__conversation_search"
]
```

In Claude Desktop 20.3155.0 or later, the name disables both the search and the list of tasks, and Claude in a chat can't open the live artifacts, designs, and slide decks that other sessions made. Before 20.3155.0, it disables only the search.